**The `read_doc_contents` tool**

`read_doc_contents` is the reader tool in Claude Academy's example Model Context Protocol (MCP) server, written for version 1 of the MCP Python SDK. It accepts a `doc_id` string and looks it up in `docs`, the in-memory dictionary of documents. An unknown ID raises a `ValueError`. With a valid ID, Claude receives the full document content as a string.

```python
@mcp.tool(
    name="read_doc_contents",
    description="Read the contents of a document and return it as a string."
)
def read_document(
    doc_id: str = Field(description="Id of the document to read")
):
    if doc_id not in docs:
        raise ValueError(f"Doc with id {doc_id} not found")

    return docs[doc_id]
```